Get Artifact Activity, a beta analytics endpoint of the Claude API, can be called from curl with the command below, which fetches artifact activity for 2026-09-01. The `-G` flag sends the `date` value as a query parameter on a GET request. The `anthropic-version` header is optional on this endpoint, and the key in `$ANTHROPIC_API_KEY` needs the `read:analytics` scope.

```bash
curl -G https://api.anthropic.com/v1/organizations/analytics/artifacts \
    -H 'anthropic-version: 2026-10-21' \
    -H "Authorization: Bearer $ANTHROPIC_API_KEY" \
    -d 'date=2026-09-01'
```